A podcast-production tool hands each episode to several cooperating agents: one summarizes, one writes show notes, one checks facts. A particular episode cost more than usual, and the developer wants to find which part of the team was responsible and whether any part was carrying a very large context.

In Claude Managed Agents (beta on the Claude API and Claude Platform on AWS), a multiagent session's activity is divided into threads. The Claude Console's session viewer, limited to Developers and Admins, summarizes them in the **Threads** tab of its Inspector side panel. Every thread appears there with its status, context size and cost.

The developer opens the episode's session from `platform.claude.com/sessions`, scans the list for the expensive thread and selects it. The details include the agent, the model, context usage and cost.